**Q: Here's an odd one. Zoom Contact Center shows a recording row for the engagement, but I can't get the media or transcript, and sometimes the transcript download simply fails. How should my code deal with this?**

The partner-built Zoom plugin for Claude, in Anthropic's knowledge-work-plugins repository, addresses these cases in its Contact Center reference, along with transcript payloads that differ from expectations. Its advice has four parts. Check the recording's duration and status before attempting a download. Handle the not-ready and no-recording states explicitly. For newly completed engagements, retry with bounded backoff, meaning spaced-out retries with a limit. Finally, keep fallback handling for recording metadata that is empty or partial.